**Gateway, Redis and nginx run as root in the claude-cookbooks Kubernetes tier**

The gateway, Redis and nginx are the supporting services in the Kubernetes hosting tier for the Claude Agent SDK in Anthropic's claude-cookbooks repository. They are not hardened: each runs as the default (root) user of its stock image. The README explains that "The hardening budget went to the agent pods, which are the ones running model-driven code". It advises locking down the remaining services to your organization's baseline before production.